**Decision guide: picking an effort level for a Claude Opus 5.5 coding agent**

Effort is a per-request lever on Claude Platform that exchanges cost for intelligence. Anthropic swept it for Claude Opus 5.5 on an internal agentic-coding benchmark of 370 repository tasks:

| Effort | Attempts solved | Cost per attempt |
| --- | --- | --- |
| `low` | 74.8% | $0.35 USD |
| `medium` (default) | 86.6% | $0.84 USD |
| `high` | 88.4% | $1.38 USD |
| `xhigh` | 91.1% | $4.11 USD |

**If the budget is near the `low` row,** look at Claude Sonnet 5.5 as well. At its default, `high`, it scored 77.8% for $0.33 USD per attempt. That is about 9 points under Claude Opus 5.5 at its default, for roughly two fifths of the cost.

**If the `medium` and `high` rows look right,** include Claude Fable 5.2 at `low` in your tests. It scored 88.9% for $1.05 USD per attempt, with one attempt per task. At matching `medium` effort, Claude Opus 5.5 cost less than two thirds as much per attempt as Claude Fable 5.2, though the Fable 5.2 figure rests on a single run.

**If accuracy outweighs spend,** the `xhigh` row has two neighbors. One is an advisor pairing, in which Claude Opus 5.5 does the work at `high` and consults Claude Fable 5.1 for advice; it reached 90.1% at $2.92 USD per attempt. Against Opus 5.5 alone at `medium`, the pairing bought 3.5 points for about 3.5 times the money. The other is Claude Fable 5.2 at `high`, its Messages API default, which scored 93.5% for $5.39 USD per attempt.